**Q: Anything to watch for before I try `max` effort on Claude Sonnet 5.5?**

Watch for extra work after the task is done. At both `xhigh` and `max`, Claude Sonnet 5.5 can begin its own rounds of review once it has finished. Those rounds add time and consume more tokens.

There is a ready-made prompt for this. In the Prompting Claude Sonnet 5.5 guide, find the heading "Thoroughness at `xhigh` and `max` effort" and add the prompt beneath it to your system prompt. It keeps that additional work on the task. Sonnet 5.5's default effort on the Messages API is `high`.